**A Bedrock upstream without `base_url`**

Leaving `base_url` off an Amazon Bedrock upstream matters to the Claude apps gateway when one particular setting is also in place. With the Claude Code 2.1.359 release (January 5, 2027), the gateway started warning as it starts up if a Bedrock upstream lacks `base_url` while that setting is on. The setting in question is `AWS_USE_FIPS_ENDPOINT=true`.